**Q: Several sessions write to one shared memory store. Can I trace a change back to whichever session made it?**

Yes. In Claude Managed Agents (memory stores are in beta), a write to a `read_write` mount is persisted to the store and produces a memory version, an immutable record of the change, attributed to the session that wrote it. Those writes also stay in sync across the other sessions sharing the store.

Timing differs on self-hosted sandboxes. There, the store's directory isn't a live mount but a local copy that your environment worker syncs with the store. A change made in that copy reaches the store, and therefore other sessions, only when a sync happens.